**Keeping network isolation while dropping file limits in the Claude Code sandbox**

The Claude Code sandbox can give commands unrestricted read and write access to the host's files and still isolate their network traffic. Network isolation continues, filesystem isolation is skipped, and the only caveat is that some filesystem limits still hold when `CLAUDE_CODE_SUBPROCESS_ENV_SCRUB` has the value `1`. This mode is off unless you turn it on, and it suits trusted workloads only. The Boolean setting that enables it is `sandbox.filesystem.disabled`, which defaults to `false` and takes effect when set to `true`.